**Slightly lost newcomer:** I keep scrolling through autocomplete on my tracing options builder looking for the content mode setting. Am I on the wrong object? This is the Anthropic Java SDK.

**Answer:** You are one level too high. The content mode belongs to the nested `traces` options inside `OpenTelemetryOptions`. Read the existing nested options with `envOptions.traces()`, convert them with `toBuilder()`, set `contentMode`, build, and hand the result back through `.traces(...)`.

```java
var envOptions = OpenTelemetryOptions.fromEnv();
var client = AnthropicOkHttpClient.builder()
    .fromEnv()
    .openTelemetry(envOptions.toBuilder()
        .traces(envOptions.traces().toBuilder()
            .contentMode(OpenTelemetryContentMode.CONTENT)
            .build())
        .build())
    .build();
```

Note the two separate `toBuilder()` calls, one for the outer options and one for `traces`. The value `CONTENT` comes from `com.anthropic.core.opentelemetry.OpenTelemetryContentMode`.